Before adding a new tool to Claude, a volunteer who runs evening language courses likes to know what comes in the package and whether any part reaches an outside address. She is looking at a way to print completion certificates for her students.

The plugin she has found is Certificate Maker, in the Claude marketplace. Under "What's included", its listing shows two components. The first is Pagespool for CairoSVG, which connects to api.pagespool.com. The second is named certificate-maker, and it is described as being for use when someone wants a certificate, an award or a diploma to print.

That answers both of her questions: Certificate Maker has two parts, and the one listed with a connection is Pagespool for CairoSVG, at api.pagespool.com. The plugin as a whole turns a list of names into one finished page for each person.